Engineers at a chip-testing lab want a runbook entry for each way their bulk yield-report analysis can fail. Their developer needs the list of causes.

A dynamic workflow run in Claude Managed Agents (beta) that can't finish ends with `workflow_run.status_ended` and `result.type` `"error"`. Today `result.error.type` takes four values:

- `timeout_error`: the run's lifetime passed.
- `thread_limit_error`: the run went over its thread limit.
- `program_error`: the workflow failed.
- `unknown_error`: the server couldn't continue the run, the run went over one of the server's further limits on a workflow, or the session terminated on an unrecoverable error.

New values can appear, so the runbook needs a fallback entry for a generic failure. `result.type` is still `"error"` in that case.

```python
# Python; RUNBOOK is the lab's own dict
entry = RUNBOOK.get(event["result"]["error"]["type"], "generic failure")
```